# Planning Table: Reviewing a Backlog of App Feedback with the Claude API

A product team must turn a large backlog of user reviews into a themed report by morning. Nobody watches the run, so finish time is the measure. Four options are on the table.

| Option | How it saves time | What to watch |
|---|---|---|
| Classify independent reviews concurrently | Requests overlap | Rate limits then bound the job's time |
| Pack several reviews into one request, where the task allows | Fewer requests | Packing changes what the model reads, so check quality per review on an eval |
| Return more per tool call, through bigger pages or several review IDs at once | A heavy task needs fewer calls | More input tokens and a growing context |
| Give each theme to a subagent | The task waits for the slowest piece, not the sum | Possible extra cost |

**About the subagent row.** A subagent is a separate Claude request with its own context. It works on one independent subtask, such as "complaints about login", and returns only what it found. Each subagent reads its own context, and requests sent at the same moment do not share a prompt cache, which is how cost can go up.

**Choosing subagent settings.** The model and effort that suit the report-writing main agent are not automatically right for a theme summary. Select them for the subtask. Then assess the result by the seconds, quality and cost of the complete report, because the subagent's own numbers are not the test. The team's cost limit applies to the entire configuration, meaning the main agent and all subagents added together.

Actual seconds vary with the model, workload, traffic and network, so time each option on the real job.